Run the same multi-turn conversation on Claude Sonnet 5.6 and on Claude Haiku 4.5, and past reasoning is accounted for differently. Claude Sonnet 5.6 keeps earlier-turn thinking by default, so it fills context space and is charged as input. Claude Haiku 4.5 strips it by default, leaving no charge and no context use. Within an unfinished turn the two agree: the Claude API bills thinking from earlier requests of the turn in progress as input, and it uses the context window.